A backend developer named Sofia wrote an error handler that reads a `detail` field from every failed search or document request. It worked against her team's Glean-compatible test backend, and she asks whether she can count on that field everywhere.

She cannot. The Glean API reference in the enterprise-search skill from Anthropic's claude-tag-plugins repository says that compatible backends sometimes return this body:

```json
{"detail": "..."}
```

It says to treat that shape as a backend convention, not part of Glean's spec. On real Glean, the structured error body, the `ErrorInfo` object, is returned for `403` and `422` on `/search`. Other 4xx responses, and all `/getdocuments` errors, have no published body schema and may be empty or plain text.

Sofia's handler needs to cope with a missing `detail` field, an empty body and text that is not JSON, using the HTTP status to tell what went wrong.